**`ShoppingToolExecutor` and `MerchantToolExecutor`**

`ShoppingToolExecutor` (in `shopping_agent/executor.py`) and `MerchantToolExecutor` (in `merchant_agent/executor.py`) are the role executors of the reference agents in anthropics/commerce-agents. Both are built over `BaseToolExecutor`, defined in `commerce_common/execution.py`. Every tool call passes through the executor for its role, whichever path the agent runs on. There are three such paths: the Messages API runtime, the Agent SDK toolset and the MCP server. All three call the same `execute` method, and that method never raises.